One way to lower cost on Claude Fable 5.2 may be to stop telling the model how many tokens it has available. In Anthropic's coding tests, run at the `high` and `xhigh` effort levels, cost dropped and results were equivalent after a large allowance was removed from the prompt. Claude Fable 5.2 adjusts its spending to the size of the figure it sees, so an application that displays a token budget and the remaining amount should be tested with that display removed.